A podcast show-notes generator retries whenever anything goes wrong while Claude streams a tool's arguments. After a credential stopped working, the job looped without end, logging "bad JSON" on every attempt although the real problem was authentication.

The handler was too broad. With `eager_input_streaming`, where the Claude API sends tool input without buffering or validating it, the Python and TypeScript SDKs raise an error for JSON they cannot parse at all. In Python this is `ValueError` from the stream iterator. The handler should catch only that parse error.

The SDK's typed API errors, such as `RateLimitError` and `AuthenticationError`, should be rethrown, so that a rate-limit or auth failure is not mistaken for bad JSON. The retries for real parse failures also need a cap. With both changes, the generator surfaces the authentication failure at once and abandons a repeatedly malformed response after a bounded number of attempts.